**How a vector database decides which embedding is closest**

When a RAG (retrieval-augmented generation) system selects a text chunk for Claude's prompt, the vector database looks at the angle between the query's embedding and each stored embedding. It takes the dot product of the two vectors and divides by the product of their magnitudes, written as `cos(a) = (A · B) / (||A|| · ||B||)`. The result is the cosine of the angle separating them. This measure is called cosine similarity, and it drives the fifth step of the pipeline.